A tax manager asks Claude Code for two TRES Finance exports: a cost basis inventory and a breakdown of some rolled-up transactions. She wonders why Claude needs an asset class and a list of hashes first.

The tres-report-create skill's rules name required filters for both. `ROLLUP_BREAKDOWN` must be given `identifier_In`, the rollup parent hashes to decompose; without it the report is empty. `COST_BASIS_INVENTORY` needs exactly one `children_Asset_AssetClass_In`, an asset-class id. If it is missing or there are several, the report finishes with `status: ERROR` ("must select exactly one asset class"). Ids come from this query:

```graphql
query { assetClass(limit: N) { results { id name symbol } } }
```

The skill normally picks the trigger query from a report's `entitiesType`, but `COST_BASIS_INVENTORY` is an exception and triggers via `transaction`, not `organizationBalance`.